**Getting a new domain file into an existing data skill**

After a reference file for a new domain has been written, it still has to become part of the analyst's skill. Claude is instructed to add the file, list the new domain in SKILL.md's "Knowledge Base Navigation" section, repackage the skill, and then show the user the updated result. These four actions close out Iteration Mode as Step 4, "Update and Repackage", in data-context-extractor, the skill in the data plugin of Anthropic's anthropics/knowledge-work-plugins repository that generates and improves company-specific data analysis skills.